A machine learning engineer who edits vim-style in Claude Code gets a question from Claude. He moves to the row for writing his own answer, changes his mind, and presses Escape. The question stays on the screen.

With vim mode on (the Editor mode setting in `/config`), Escape in the `Other` row of a question does not cancel right away. The row starts in INSERT mode, the mode for typing text, each time it receives focus. Screen reader mode is the exception to that starting mode. Pressing Escape in the row switches it to NORMAL mode or drops a half-typed vim command.

To close the question, he presses Escape again in NORMAL mode. His first press only changed the row from INSERT to NORMAL, so a second press cancels the question.